**File paths and file names in an Agent Skill**

File paths and names guide Claude through an Agent Skill, because Claude navigates the Skill's directory like a filesystem. Two conventions apply.

| Item | Use | Avoid |
|---|---|---|
| Path separator | `reference/guide.md` | backslashes, as in `reference\guide.md` |
| File name | `form_validation_rules.md` | `doc2.md` |

Forward slashes are the rule even on Windows, and a file's name should indicate what the file contains.